The diff step of reg-gap-analysis, a privacy-legal plugin skill in Anthropic's claude-for-legal repository, fills in the same fields for every requirement of a regulation. It records what the regulation says and what the company currently does, then rates the gap None, Partial or Full. For a partial or full gap it states specifically what is missing. Effort to close is one of four options: policy update only, product change, vendor renegotiation or new process. The last field is risk of non-compliance, covering regulatory penalty range, enforcement likelihood and reputational risk.